An IT administrator named Hana is reviewing the skills that staff turn on in their claude.ai accounts. She wonders whether someone could write a description full of tags and hidden characters that passes itself off as the coding tool's own markup.

Claude Code handles this for synced skills, which are skills it downloads from a claude.ai account. It sanitizes the display text that such a skill supplies, the description being one example. Control characters are stripped out. In any of that text that reaches Claude, angle brackets are also escaped, which keeps the text from imitating Claude Code's internal formatting.

The cleanup exists only in Claude Code v2.1.228 or later. Hana's practical step is to confirm that the installations she is responsible for run at least that version. The rule covers the display text a synced skill supplies in its frontmatter.